**Creating an agent and sending it a prompt**

Getting an answer to a prompt from the reference agent in anthropics/claude-quickstarts takes an import, a constructor call and a run call. The constructor receives a `name`, a `system` string, a `tools` list and an `mcp_servers` list, and the prompt then goes in as a plain string:

```python
from agents.agent import Agent
from agents.tools.think import ThinkTool

agent = Agent(
    name="MyAgent",
    system="You are a helpful assistant.",
    tools=[ThinkTool()],  # Local tools
    mcp_servers=[
        {"type": "stdio", "command": "python", "args": ["-m", "mcp_server"]},
    ]
)
response = agent.run("What should I consider when buying a new laptop?")
```

These steps rely on the `Agent` class and its `run` method from the repository's `agents` project.